**Design note: memory and retention when moving to Chat and Cowork unified**

*Scope.* This note concerns Enterprise organizations adopting the new unified Claude experience, shown in admin settings as Chat and Cowork unified, which joins chat and Cowork in one conversation.

*Migration.* After the move, memory is transferred to a new memory system. The old memory may be deleted 14 days later. It may go sooner than that if it is already past the data retention period, so plans shouldn't treat the 14 days as a guaranteed window.

*Two kinds of memory.* Account memory and project memory follow different rules.

- Account memory falls under the custom data retention setting for chats.
- Project memory is deleted when its project is deleted, whether a user removes the project or the project data retention period does.

*The setting behind these rules.* Custom data retention is configured in Organization settings and governs conversations, projects, and artifacts. Its minimum is 30 days. For a conversation, the period counts from the latest activity, and activity in a cloud session that Claude started from the conversation counts as much as activity in the conversation. When an organization has set no custom period, conversations are kept until the member deletes them.

*Gaps to record.* Custom data retention doesn't cover the memory of members who have left the organization. It also doesn't cover memory or transcripts held by products outside chat and Cowork, such as Claude Code (on the web as well) and Claude Tag. A retention summary for the organization should list these items separately from account and project memory.